**Turning off or limiting PR Steward for all your pull requests**

If you want PR Steward, Claude Code's agent for GitHub pull requests, to do less on every pull request you open, or to stop starting by itself, change a personal setting on claude.ai. First make sure a GitHub account is connected, because the setting can't be changed without one. Then pick **Off**, **Only when tagged**, **Act on its own**, or **Customize**. These choices are under **PR Steward** in **Settings > Code**, at https://claude.ai/settings/claude-code#pr-steward.